**I'm writing the timeout config for the worker that answers Claude's programmatic tool calls. Can I just read `expires_at` from the paused response and use that?**

No, that value is too late. With programmatic tool calling on the Claude API, Claude's code in the code execution container pauses while your application runs the tool, and it stops waiting for the result after about 4 minutes. The `expires_at` timestamp on the paused response falls after that timeout, so a worker that treats it as the deadline can reply once the call has already timed out.

Base your worker on the roughly 4-minute limit and send each result as soon as you have it. If a tool runs anywhere near that long, consider making its execution faster.